Residents joining a neighborhood association's web meeting sometimes report hearing nothing, and others cannot tell who is talking. Omar, who built the page, wants to detect both situations.

The audio events of the Zoom Video SDK for Web cover them, as the API reference in the partner-built Zoom plugin (anthropics/knowledge-work-plugins) shows. `auto-play-audio-failed` fires when auto-play is blocked. It has no payload, so the callback takes no arguments. Here `client` is the `VideoClient`:

```typescript
client.on('auto-play-audio-failed', () => {
  console.log('Auto-play blocked');
});
```

To highlight who is talking, Omar listens for `active-speaker`, which delivers an array, `ActiveSpeaker[]`. Two other audio events round out the group. `current-audio-change` reports a changed audio state with `{action, source?, type?}`, in which `source` and `type` are optional. `host-ask-unmute-audio` fires when the host asks for unmute, and its payload is `{reason}`.